**Which AWS CLI command actually applies for end-customer ZDR on Amazon Bedrock, and what should I do about a `ResourceNotFoundException`?**

This command requests zero data retention (ZDR) access for the AWS account:

```bash
aws bedrock start-trusted-access-program-account-application \
  --program-identifier anthropic-zdr-platform \
  --region us-east-1
```

A successful response contains an `applicationToken`, which goes into the Verification Portal link that you send to your admin.

`ResourceNotFoundException` tells you that AWS isn't offering the program to that particular account. In that case, pass the AWS account ID along to your Anthropic account team.